Claude Platform authentication comes with three credential options. The first is the API key. The second is interactive OAuth login. The third is Workload Identity Federation, which is commonly shortened to WIF. A developer setting up access to the Claude API chooses among these three, so an API key is only one of the available ways to authenticate.